# Optional string headers when creating a Claude Message Batch

Besides its request body, a call that creates a Message Batch in the Claude API can carry three optional headers, all of them strings. A Message Batch is a set of Messages API requests submitted together through `POST /v1/messages/batches`. The version header is called `anthropic-version`, the user profile header is `anthropic-user-profile-id`, and the workspace header is `anthropic-workspace-id`. None of the three is marked as required for this endpoint.